To shave time off each inspection, a construction punch-list app opens blank assistant runs in advance and plans to fill in credentials, limits and attachments once a site manager picks a job. That plan collides with how Claude Managed Agents treats sessions, the running instances of an agent. Four settings have to be decided in the `client.beta.sessions.create()` call:

- `async_tools`, which lets the agent keep working while tool calls run, is create-only.
- `vault_ids`, the references to stored credentials, is create-only, and an update that sets it is rejected.
- Memory stores attach only through `resources` at creation, and `resources.add()` cannot attach them.
- `budget`, the spending cap, can be changed or removed later but never added.

The app should create each session after those choices are known. Fields such as `title` and `metadata` remain editable through an update.